# Worked example: upgrading an admin dashboard from Anthropic Go SDK 2.12.0

A platform team keeps an internal dashboard in Go on version 2.12.0 of the Anthropic Go SDK and has four requests to meet. The task is to find the lowest version that satisfies all of them.

**Request 1: show spending per claude.ai Project and per Project tag.** Version 2.21.0 (2026-12-10) added filtering and grouping by each of these to the usage and cost reports, and it supported Project tags in the Admin API.

**Request 2: list Connector Requests.** These came to the Admin API in 2.20.0 (2026-12-09), together with Connectors and Connector Request Blocks.

**Request 3: display and change the IP allowlist.** Version 2.20.0 supported reading the allowlist and replacing it.

**Request 4: find workspaces by user profile.** The `user_profile_ids` filter on listing workspaces dated from 2.19.0 (2026-12-07).

The highest requirement is 2.21.0, so the team picks that version.

**Error codes picked up on the way.** The team adds handler cases for `image_dimensions_too_large` (2.13.0, 2026-11-20), `organization_url_fetch_disabled` (2.18.0, 2026-12-03) and `storage_capacity_reached` on workspaces (2.19.0). Two more came from 2.16.0 (2026-11-30): `api_key_requester_unconfirmed` in the Admin API and `user_profile_cleared` on workspace updates.

**Features gained without asking.** Version 2.19.0 also supplied `plugin_id` in organization skills analytics and typed errors for the eligibility list methods. The Claude Tag Bundle repositories and plugins endpoints came with 2.20.0, and `delivery_health.traces` on beta telemetry destinations came with 2.21.0.